Any thinking done before a summary is written uses up part of the same budget the summary needs. When asking the Claude API to condense a conversation, size that budget generously. Claude Opus 5.6 writes long summaries, so 16,000 tokens is the minimum to allow on that model, and at `xhigh` or `max` effort the figure is at least 64,000 with the response streamed. The parameter that sets this cap for an entire on-demand compaction call (beta header `compact-2026-09-04`) is `max_tokens`.